**Header on the Claude API, body field on InvokeModel**

The string `mid-conversation-output-config-2026-07-01` travels in different places depending on the endpoint. On the Claude API it goes out as a beta header. A request to the Amazon Bedrock InvokeModel API, also called `bedrock-runtime`, carries it inside the body instead, as an element of an array. Either way, it turns on per-message effort, the beta for changing Claude's effort level with a `system` message. The body array that receives the value is named `anthropic_beta`.

```json
{"anthropic_beta": ["mid-conversation-output-config-2026-07-01"]}
```